**Q: 400 error on Claude Opus 4.8 after adding thinking block clearing. I never disabled thinking. What gives?**

On Claude Opus 4.8, leaving out the `thinking` field means thinking is off, and that is enough to cause this error. Thinking block clearing, which you configure through `context_management` in the Claude API, requires thinking to be on. A request that asks for it while thinking is off returns a 400 error.

You have two fixes. Turn thinking on explicitly:

```json
"thinking": {"type": "adaptive"}
```

Or drop thinking block clearing from `context_management` for requests that run without thinking. Check the same thing on Claude Opus 4.7, Opus 4.6 and Sonnet 4.6, which are also off when the field is absent.